# How to see an MCP App in Claude Desktop and start your own

An MCP App is interactive UI, such as a chart or a map, that an MCP server renders inside a Claude conversation. The quickest way to see one is to run a published example server locally in Claude Desktop.

**1. Connect an example.** In Claude Desktop, open **Settings > Developer**, click **Edit Config**, and add the customer segmentation server to `claude_desktop_config.json`. Save the file and restart the desktop app.

```json
{
  "mcpServers": {
    "customer-segmentation": {
      "command": "npx",
      "args": ["-y", "@modelcontextprotocol/server-customer-segmentation", "--stdio"]
    }
  }
}
```

This entry fetches the latest published version each time, so pin a version if you keep it beyond a trial.

**2. Prompt Claude.** After the server is connected, ask Claude to use it. With this server, ask Claude to show you recent customer data.

**3. Answer the permission prompt.** Claude may ask whether it can display the app. **Allow once** is one answer, and **Always allow** is meant for a server you trust. The app then appears inline in the conversation.

**4. Move on to your own app.** The Claude docs include a guide, "Add an interactive UI to your MCP server", that adds a one-tool MCP App to their quickstart server. It uses plain JavaScript and needs no build step. If you prefer a framework, the modelcontextprotocol/ext-apps repository holds example implementations in vanilla JS, React, Vue, Svelte, and more.

**5. Report what you find.** Problems and suggested changes to MCP Apps go to mcp-apps@anthropic.com, or into an issue on the modelcontextprotocol/ext-apps repository on GitHub.